A product manager has collected complaints about his product's getting-started page and has just installed the Mintlify plugin from the Claude plugin marketplace. He is looking for a command or switch that turns it on.

The plugin's listing describes a simpler route: ask Claude to help with any Mintlify task, and the plugin's skill activates automatically. The request itself is the trigger. One of the suggested prompts fits his case exactly: "Update the quickstart guide based on this user feedback". The listing offers two others to try. "Set up a changelog" asks for a record of changes, and "Use the mint CLI to get recent user comments and identify any pages to update." has Claude use the mint command-line tool to gather comments and pick out pages that need work. The manager can send the first prompt along with the complaints he gathered.